**The pool-wide principal set in Claude Tag's Google Cloud setup**

`principalSet://…/workloadIdentityPools/claude/*` is the pool-wide principal set, shown here for a workload identity pool with the ID `claude`. When granting Google Cloud IAM roles to Claude Tag's federated identity, give this set nothing. Roles go instead to a `principal://` member for one agent or to the `attribute.org` principal set for all of the organization's agents, where an agent is Claude's identity in one Slack channel. Whichever member receives the role, grant only what Claude needs.